Wedding venues send brochures to an event-planning marketplace, which has Claude pull out capacities and menus. Some brochures use ornate script lettering, a few have pale text over photos, and several landscape pages arrive turned on their side. The developer wants an intake checklist.

The best practices for PDF support on the Claude API supply one. For optimal results, PDFs should use standard fonts, their text should be clear and legible, and pages should be rotated to proper upright orientation. Large files should be split into chunks when needed. Each page reaches the model, such as `claude-opus-5-6`, as an image alongside its extracted text.

The marketplace can rotate pages before sending and ask venues for plainer versions. It can also divide oversized brochures, because dense PDFs can fill the context window before reaching the page limit.